A copied command returns nothing in a print-on-demand shop's cluster, in the middle of a security incident. The developer remembers that the team gave the install its own name, `print-tunnel`, when setting it up.

The Helm commands in the compromise response for a Claude Enterprise MCP tunnel use `values.yaml` and the name `mcp-tunnel` unless a step says otherwise. An install with another install name uses that name in place of `mcp-tunnel` in each of its steps and commands, including those on linked pages. The uninstall line from the stop commands changes from

```bash
helm uninstall mcp-tunnel -n mcp-tunnel
```

to

```bash
helm uninstall print-tunnel -n print-tunnel
```

The label selector likewise becomes `app.kubernetes.io/instance=print-tunnel`. The stop commands still run only after the Owner has archived the tunnel.